**Briefing: Anthropic's May 2026 article on Claude in legal work**

Anthropic published "Deploying Claude across the legal industry" on May 15, 2026. The article introduced a practical deployment guide written to help leaders in the legal industry chart how they roll out Claude.

*The evidence it cites.* The article opens with a figure from outside Anthropic. A 2026 FTI Consulting / Relativity General Counsel Report found that 87% of general counsel reported generative AI use within their teams. The same measure stood at 44% the prior year and at 20% in 2023.

*The argument it makes.* Anthropic's position was that legal work was becoming more demanding on two fronts: matters were more complex, and clients expected faster turnaround. In Anthropic's view, the firms and legal departments pulling ahead were the ones embedding agentic AI into how their lawyers actually practice. This claim is Anthropic's own, separate from the survey result.

*The work it describes.* According to the article, legal teams across the industry were already running Claude in six kinds of work:

- contract review and redlining, meaning the marking up of proposed changes to a contract;
- M&A (mergers and acquisitions) diligence;
- privacy impact assessments;
- regulatory monitoring;
- litigation prep;
- outside counsel oversight.

Anthropic added that most of these teams were using more than one Claude product to do this work.